`inferenceIdpOidc`, the managed Claude Code key (v2.1.347 or later) that has developers sign in to an LLM gateway with company accounts, is ignored in two situations. Claude Code ignores it when a cloud provider is selected through a variable such as `CLAUDE_CODE_USE_BEDROCK`. Claude Desktop ignores Claude Code's key as well, and instead reads a key with the same name from its own configuration.